Unless a question fixes the precision, a choice right to the nearest whole unit can be defended even when the keyed answer is right to the tenth. A similar ambiguity arises when options are full statements like "No, because…": more than one may reach the correct verdict with different justifications, which is acceptable only if the question asks to be judged on the reasoning. Anthropic's k12-check-for-understanding skill, in the anthropics/k12-teacher-skills repository, names both as sources of a second defensible answer.